**Q: I upgraded the MCP Inspector and `mcpdo` now fails with `daemon_version_mismatch`. I never started any daemon. Do I need to reinstall?**

Reinstalling isn't necessary. `mcpdo` keeps its connections in a daemon, a background process that starts automatically, which is why you never launched it yourself. The one still running on your machine belongs to the previous release, and after an upgrade such a daemon is refused with that error. Stop it:

```bash
mcpdo daemon stop
```

The next `mcpdo` command you run starts a fresh daemon. In normal use it also shuts down without your help, exiting about a minute after the last connection closes.